An organization may want people to keep using Desktop Code sessions over SSH to other hosts and in the cloud, while no session runs on the device itself. Claude Code provides `disableDesktopLocalSessions` for that arrangement. Only on-device sessions are switched off by it, and the SSH and cloud options stay. An administrator has to deploy it in managed settings, the one scope in which the key is read.